**Entry number 1,001 in a Claude Tag repository update**

Picture a Bundle whose write access list has exactly 1,000 distinct entries. Sending that list plus `acme/billing` through Update Bundle Repositories would bring it to 1,001, so the Claude Tag API (beta, Claude Enterprise only) answers `400`. Only updates that add an entry face the repository limits, which means a request that merely removes entries is unaffected. When you count, treat each `owner/*` entry as a single item. The error code for this refusal is `repository_limit_exceeded`.